# Choosing between auto-fix and PR Steward on your pull requests

Claude Code has two features that can watch a GitHub pull request. PR Steward is turned on for repositories in your Claude organization and marks the pull requests it watches with the `claude-pr-steward-watching` label. Auto-fix is a toggle on an individual cloud session. The two don't work on the same pull request together, so you have to pick one.

**You are content to let PR Steward handle the work.** Change nothing. In a repository where PR Steward works on your pull requests, the **Auto-fix** toggle on a cloud session is unavailable, which is expected.

**You want auto-fix on pull requests that you open from now on.** Turn PR Steward off for yourself by setting your own PR Steward option to **Off**. Consider the reach of that option first. It isn't limited to one repository: it covers your pull requests in every repository.

**You want auto-fix on a pull request that PR Steward is watching now.** Two steps are needed:

1. Set your own PR Steward option to **Off**.
2. Stop PR Steward on that pull request.

The option by itself handles later pull requests only. While PR Steward is still watching, a request to auto-fix the pull request fails, and claude.ai/code shows `PR Steward is already watching this PR.`

**You want PR Steward on a pull request that auto-fix is watching.** PR Steward doesn't start when another Claude session in your Claude organization is already watching the pull request, such as a cloud session with auto-fix on. Turn off auto-fix in that session, then comment `@claude steward` again.